A plan that completes without errors can still be dangerous. An engineer at a dental-supply wholesaler upgrades Anthropic's Terraform provider, runs the plan, and sees a proposal to destroy a resource that nobody edited. The configuration decides whether to create that resource by testing an attribute against a quoted text value.

The provider release announced on December 15, 2026 included breaking changes: some arguments and attributes became objects. The two mistakes this allowed behaved differently. Setting such a value as a string stopped `terraform plan`, so it was obvious. Comparing one with a string gave no error and could make Terraform change, destroy, or create resources.

The engineer holds off on applying, searches the configuration for string comparisons on provider values, and checks each against the provider's changelog on GitHub, which has the full list and the steps.